Input constraints limit what an Agent Skill script will accept. The script should reject ambiguous input with a clear error rather than guess at what the agent meant, and it should use enums and closed sets (fixed lists of allowed values) where possible. A `--format` flag restricted to `json`, `csv` and `table` is one such closed set, and a value like `xml` gets an error listing the three valid choices.